# Matching an administrator's request to a Claude Code managed setting

Each request below maps to one Claude Code managed setting for plugins, along with the expectation that the setting won't meet.

**"Restrict which hooks run on developer machines."**
Use `allowManagedHooksOnly`. Tell developers in advance that hooks from plugins they enable themselves aren't trusted by it.

**"Disregard the tool lists that plugins declare."**
Use `allowManagedPermissionRulesOnly`. Claude Code then ignores the `allowed-tools` field in a plugin's skills and commands, with exempt sources as the exception. It won't keep any plugin from loading.

**"Pick which plugins can push channel messages."**
Use `allowedChannelPlugins`. Your list takes the place of the default list of permitted plugins, and the setting depends on `channelsEnabled: true`.

**"Suggest plugins only from marketplaces we choose."**
Use `pluginSuggestionMarketplaces`, which names the marketplaces (plugin catalogs) whose plugins may appear as install suggestions in the terminal. The built-in tips aren't governed by this key.

**"Show our own guidance next to the plugin trust warning."**
Use `pluginTrustMessage`. Your text is appended to the trust warning in the `/plugin` details pane, and you can't reword the warning itself. On v2.1.339 or later, users who type `/plugin install` followed by `name@marketplace` or a git address read your text after the install rather than before it.